Setting `deletion_protection = false` is the first step in destroying or replacing a protected resource with the Anthropic Terraform provider, and it needs an apply to itself:

```hcl
deletion_protection = false
```

Only after that change has been applied alone do you go on to the destroy or the replacement. If you replaced the resource, change the argument back to `deletion_protection = true` and apply once more so the new resource is protected.